Just 20 of 226 stopped attempts passed for Claude Fable 5.2, 9 of 117 for Claude Fable 5.1 and 1 of 66 for Claude Opus 5.5 on Anthropic's internal repository tasks. Turns long enough to trigger such a stop were uncommon: with 128,000 tokens allowed per turn, the share that ran over the smaller limit was 1.7%, 0.46% and 0.56% for those models in the same order. The limit that ended these attempts was an output cap of 16,384 tokens per agent turn.